**Counting the judge's tokens in a round's spend**

Spend reported while hill-climbing a Claude-powered app (`/claude-api hillclimb`) includes the judge model whenever a `results.jsonl` row carries `judge_model` and `judge_usage`. Those tokens are priced at the judge's rates and added to the row's own `usage`, priced at its `model`'s rates. The runner records tokens and does no pricing. With the full report viewer on disk, the viewer does the arithmetic; lacking it, each row is priced when reporting, and cache writes count as 1.25× input. The per-row result, which feeds `$/run` and `spend` in the status table, is `cost_usd`.